A Linux developer has a shell startup file that defines a `runtests` shortcut only when the terminal opens inside his game project. In a sandboxed Claude Code session, Claude finds no such command.

Claude Code 2.1.349 (December 16, 2026) changed sandboxed sessions on macOS and Linux to run shell startup files in an empty folder. His startup file therefore doesn't see the project around it, and project-only aliases and functions don't load. He can tell Claude the full test command instead of the alias.

His teammate works in Claude Desktop on a Mac and loses something more: in Claude Desktop, such variables don't load either. For those, the remedy is to set `env` in Claude Code's settings rather than depend on the startup file.